**Reusing designs that worked for other engineers**

A developer building a multi-step feature with Claude doesn't have to invent its structure from nothing. Proven starting points exist that cut development time and steer around problems other engineers have already worked through. They are recipes only, so writing the code that runs each step remains the developer's job. These recipes are called workflow patterns, and the evaluator-optimizer, a loop between a Producer of output and a Grader of it, is one of them.